# How to edit Claude Code prompts with Vim keys

Claude Code includes a Vim-style editing mode for its prompt input. These steps turn it on and cover the places where it differs from standard Vim.

**1. Enable the mode.** Open `/config` and change Editor mode, or put this in `~/.claude/settings.json`:

```json
{
  "editorMode": "vim"
}
```

To go back to ordinary editing, set Editor mode to `normal`.

**2. Learn what is supported.** The mode implements a subset of Vim's NORMAL-mode and VISUAL-mode motions and operators, not all of them. Examples include `hjkl` for navigation, `v` and `V` for selection, and the operators `d`, `c` and `y` combined with text objects.

**3. Change your Enter habit.** In standard Vim, Enter in INSERT mode starts a new line. In Claude Code it still submits the prompt, so a reflexive Enter sends a half-written message. For a newline, use `o` or `O` from NORMAL mode, or press Ctrl+J.

**4. Add an escape sequence if you use one.** To leave INSERT mode with two keys such as `jj`, set `vimInsertModeRemaps` in your user settings, which maps a two-key INSERT-mode sequence to Escape. The keybindings file is the wrong place for this, because Vim motions can't be remapped through it.